**I assumed that resuming from my session store restores the transcript into `~/.claude/projects/`, which would give me a local backup. I can't find it there, though.**

No such backup is created. When your `SessionStore` returns a transcript for a resume, the Claude Agent SDK writes it into a temporary config directory and runs the Claude Code subprocess with `CLAUDE_CONFIG_DIR` pointing there. It deletes that directory when the run ends, and the local transcript the run wrote is deleted with it.

On this path, in both TypeScript and Python, the store holds the only durable copy. If a batch of entries fails to reach the store and gets dropped, no copy survives the run, so monitor for the system message with subtype `mirror_error`.